**Q: Am I right that the finance plugin can lay out actuals against budget and forecast in the same view, instead of one at a time?**

Yes. Anthropic's variance-analysis skill, part of the finance plugin in the knowledge-work-plugins repository, provides a three-way comparison framework for this. It is a table with one row per metric, and the template uses Revenue, COGS (cost of goods sold) and Gross Profit as its rows.

Each row shows Budget, Forecast and Actual, followed by four variance columns: `Bud Var ($)`, `Bud Var (%)`, `Fcast Var ($)` and `Fcast Var (%)`. The budget variance and the forecast variance therefore each appear in both dollars and percent.